ZDR, short for zero data retention, does not cover dynamic workflows, apart from a single exception. Dynamic workflows is the beta feature of Claude Managed Agents that lets an agent write workflows, programs that run many agents and combine what they return, and start runs of them. Its ZDR status is "Not eligible." The exception applies to self-hosted Managed Agents under Legacy ZDR.